The 1-hour prompt cache duration is the better option on Claude Opus 5.5 and Claude Sonnet 5.5 when every turn follows a pause of more than 5 minutes and few pauses exceed an hour. The alternative is keep-alive requests, extra calls that stop the 5-minute cache from expiring. On these two models, Anthropic measured keep-alives at a few percent more than the 1-hour duration with 6-minute pauses, and at over 50% more with 45-minute pauses.